An astronomy club's terminal program describes tonight's sky with Claude. Its author wants members to read the description as it is produced, and also wants a footer with the length of the answer in tokens, without sending the question twice.

One streamed request in the Anthropic Rust SDK (beta) supplies both:

```rust
let mut stream = client.messages().create_stream(params).accumulate().await?;
while let Some(event) = stream.try_next().await? {
    if let Some(text) = event.text_delta() {
        print!("{text}");
    }
}
let message = stream.final_message().await?;
println!("\n{} output tokens", message.usage.output_tokens);
```

`create_stream()` delivers events as they arrive, and `accumulate()` tells the stream to build the message too. The loop pulls events with `try_next()` and prints those for which `text_delta()` returns a piece of text. After the loop, `final_message()` yields the complete message, and `usage.output_tokens` holds the number for the footer.